`POST /v1/agents/{id}` modifies the behavior of an agent that already exists in Claude Managed Agents (beta), and it is the call to use instead of creating a replacement. When the update changes the agent, the version is bumped. One exception applies. An agent managed with the `ant apply` CLI command is changed by editing its file and re-running the command, since an outside update makes the next `ant apply` refuse to run.